**Parsing a deployment run: is `session_id` always there?**

*My parser for Claude Managed Agents run records treats `session_id` as required, and it crashed on one record last night.*

Make it optional. In Claude Managed Agents (beta), every trigger attempt of a scheduled deployment writes a `deployment_run` record, and the record shows the outcome in one of two ways. It carries either the `session_id` of the session that was created or an `error.type` naming the failure.

Examples of `error.type`:

- `session_rate_limited_error`
- `vault_not_found_error`
- `environment_archived_error`
- `agent_archived_error`

Last night's record most likely held an error instead of a session. Branch on which of the two is present. Because those four values are examples rather than a complete list, keep a default case for other error types.